# Support ticket: a 400 after adding a system reminder to a Claude API tool loop

**Report.** A Python SQL assistant on Opus 5.5 began returning 400 when its developer added a one-turn reminder. The developer suspected preserved thinking, the check that ties each `thinking` block to the conversation before it.

**Finding.** The thinking check was not involved. The loop inserted the `role: "system"` message directly after the assistant turn holding the `tool_use`. The Claude API accepts a mid-conversation system message only after a user message, or after an assistant message that ends in a server-tool result. Any other position is a 400, which is separate from a binding failure.

**Resolution.** Append the reminder after the `tool_result` message it applies to, with beta `mid-conversation-system-clear-at-2026-08-21` enabled:

```python
messages.append({"role": "user", "content": tool_result_blocks})
messages.append({"role": "system", "clear_at": "next_user_message",
                 "content": "Run read-only queries in this step."})
```

The reminder then stays in `messages`. Injecting it and removing it on a later request would break preserved thinking.

**Notes sent with the fix.**

- The message can hold `text` content and nothing else.
- It cannot take `cache_control`; set the cache breakpoint on the user turn just before it.
- The next user message ends its effect, even when that message has only `tool_result` blocks, so in a tool loop it is cleared as soon as the next results go out.

**If the beta is not enabled.** Add the reminder as a `text` block after the `tool_result` blocks within the same user message and leave older copies untouched. Opus 5.5 acts on the newest one.

**If the assistant moves to Sonnet 5.5.** Do not send a reminder after every tool result, whether as a system message or as a `text` block.